# Support reply: "My users think the Claude Fable 5.2 agent has frozen"

Thanks for the details. Assuming your client already renders non-empty `thinking` blocks between tool calls, your options depend on what your platform allows.

If it supports mid-conversation system messages, have your harness watch for several tool-calling steps in a row that show the user nothing, then append this after the newest tool results as a turn-scoped system message (`clear_at: "next_user_message"`, beta header `mid-conversation-system-clear-at-2026-08-21`):

```text
The user hasn't heard from you in a while: say in a few words what you're doing, then continue.
```

Anthropic measured a longest silent stretch about half as long on multi-turn coding tasks, with no noticeable added tokens or time.

If the platform lacks such messages, or you can't change the harness, put this in the system prompt for new conversations:

```text
Every few tool calls, give the user a one-line update on where things stand.
```

It cut most long silences on the workflow automation tasks Anthropic tested.

Your users are watching live, so also consider system prompt text that asks Claude Fable 5.2 to state in one line what it is about to do, give brief updates as it works, and end with a recap that stands alone: what it found, what it did, and what's next. With such text the model spoke before its first tool call in every run of Anthropic's coding tasks. Budget for around 20 percent more output tokens per task.

Using that text together with the harness reminder increases interactive updates, yet you should still expect several tool calls to pass between them. Anthropic recommends Claude Fable 5.2 for work where no one needs frequent updates, because it handles long-running asynchronous tasks well.